The Merchkit plugin for Claude, which lets users work on a live Merchkit product catalog in conversation, provides five tools named for grid views. Merchkit's listing in the Claude marketplace gives their names as follows:

```
create_grid_view
get_grid_view
list_grid_views
reorder_grid_views
set_grid_view_column_visibility
```

Their names begin with five different verbs: create, get, list, reorder and set.